**Undoing a prompt change that made things worse**

Nadia's team sorts support tickets with an agent on Claude Managed Agents. Someone reworded the prompt, accuracy dropped, and the only copy of the old wording is in a shared document that may be out of date.

Claude Managed Agents supports server-side prompt versioning, which removes the need for that document. The Claude Cookbook's "Managed Agents tutorial: prompt versioning and rollback" (April 2026) runs the full cycle: create v1, evaluate it against a labelled test set, ship v2, detect a regression, and roll back by pinning sessions to version 1. It covers `agents.update` and version pinning on `sessions.create`, and discusses where the review gate moves when prompts are not code. Nadia can label a set of past tickets, compare both versions on it, and pin new sessions to version 1 if v2 scores worse.